A developer moving her team's chat bot to a new domain knows Zoom will check the address when she saves it, and she wants her server to reply correctly. Zoom sends the `endpoint.url_validation` event when the Bot Endpoint URL, the address that receives Zoom Team Chat webhooks, is configured or changed. Its purpose is to verify that she controls the endpoint. The payload contains a `plainToken`. Her server must respond with JSON holding the same `plainToken` and an `encryptedToken`, the HMAC-SHA256 hex digest of `plainToken` computed with the secret token. The Zoom plugin, a partner-built Claude plugin, implements this in its Team Chat webhook guide, reading the secret from `ZOOM_VERIFICATION_TOKEN` and answering with HTTP 200:

```javascript
function handleUrlValidation(req, res) {
  const { plainToken } = req.body.payload;
  
  const encryptedToken = crypto
    .createHmac('sha256', process.env.ZOOM_VERIFICATION_TOKEN)
    .update(plainToken)
    .digest('hex');

  return res.status(200).json({
    plainToken,
    encryptedToken
  });
}
```